**Google Merchant Center by Markifact**

Google Merchant Center by Markifact is a plugin listed in the Claude marketplace on claude.com. Its listing opens with a one-line summary: "Fix, manage and report on Merchant Center in Claude." The plugin therefore covers three kinds of work on Google Merchant Center, namely fixing problems, managing the account and reporting on it, all carried out from within Claude. The listing offers an "Add to Claude" link.